**Q: A friendly pilot company agreed to try our Linked billing integration before launch. Their finance lead has the Billing role. Can she link right away?**

Add her as a test user first. Until a Linked billing OAuth app is live, only the app's test users can link it, so her Billing role in the customer's Claude organization isn't sufficient yet. Once your app is set up, the order is to add your test customer's approver (her, in this case) as a test user, link and bill that test customer, and then test and publish the app. Let the pilot company know that Linked billing runs on Claude Platform OAuth, a beta service that might not be suitable for production use.